Live repositories are left untouched when the code review happens somewhere else: on an air-gapped copy, inside an isolated environment that is taken down once the run finishes. This is how the Claude Marketplace listing describes secure scanning, one of the features of Rubrik Code Guardian, an AI code security service that uses Claude to look for exploitable vulnerabilities.